**`IZoomSDKAudioRawDataDelegate` in the Zoom Windows Meeting SDK**

`IZoomSDKAudioRawDataDelegate` is the interface an app derives from to receive raw meeting audio in the Zoom Windows Meeting SDK. Audio arrives in PCM format through its own callbacks, separate from those for video. The Zoom plugin's raw capture guide sets it up by writing a derived class such as `ZoomAudioRawDataDelegate`, obtaining an `IZoomSDKAudioRawDataHelper*` from `GetAudioRawdataHelper()`, and passing the delegate to the helper's `subscribe` method:

```cpp
IZoomSDKAudioRawDataHelper* audioHelper = GetAudioRawdataHelper();
ZoomAudioRawDataDelegate* audioDelegate = new ZoomAudioRawDataDelegate();
audioHelper->subscribe(audioDelegate);
```